On the day after the March 20, 2025 launch, a freelance event planner in Denver with a paid Claude plan heard that Claude could now look things up online. She opened a chat and was unsure how to switch the ability on.

Anthropic's launch instructions for web search, then in feature preview, gave two steps. First, the user toggled on web search in their profile settings. Second, the user started a conversation with Claude 3.7 Sonnet, the model named for the feature at launch. From there, Claude 3.7 Sonnet searched the web to inform its response when applicable. The planner's job, then, was the settings toggle and the model choice, and searching followed when her question called for it.